**`result.type` for a refused request in a Claude API batch**

`result.type` is `"succeeded"` for a refused request in a Claude API batch. The refusal is visible one level down, in the result's message, which has `stop_reason: "refusal"`. That message also has the same `stop_details` object that a refusal outside a batch carries, with fields such as `category` and `explanation`. An abridged result, with the message omitted:

```json
{"result": {"type": "succeeded"}}
```

Handling written for `stop_details` on ordinary refusals applies to the batch form of the object.